**SEP-1577 on ambiguous context inclusion**

SEP-1577, a Model Context Protocol (MCP) proposal created on 2025-09-30, described context inclusion in sampling (the `includeContext` param of `sampling/createMessage`) as ambiguously defined. According to the proposal, the ambiguity made sampling particularly tricky to implement fully. Together with other precautions that sampling requires, which SEP-1577 left unaffected, it may have contributed to low adoption among clients. Sampling itself was introduced in the November 2024 MCP spec.